**A server that ends up talking to itself**

To save a window, a developer building a garden-planning agent does everything in one terminal. She exports `ANTHROPIC_BASE_URL=http://127.0.0.1:8400` so that the `ant` CLI reaches her self-hosted Claude Managed Agents server, then runs `docker compose up` there too. The server's readiness check stays `degraded`, and each turn fails.

Compose passed her shell's variable to the server, so the server now sends its requests to its own address instead of the Claude API. The repair is to start the stack again from a terminal where `ANTHROPIC_BASE_URL` isn't set:

```bash
docker compose up -d
```

From then on, she keeps one terminal for `docker compose` and a second for `ant`. If the variable wasn't the cause, the same symptoms need the server log, which shows what failed:

```bash
docker compose logs -f cma-server
```